**Reviewing a pull request that changes `output_config.effort` partway through Claude API conversations. A colleague says it will trigger 400 errors from stale thinking blocks. True?**

Not on those grounds. On models with preserved thinking, changing the effort level leaves thinking blocks valid. The edits that invalidate later thinking blocks, and can produce a 400 error when those blocks are sent back, are edits to the tools, the system prompt or an earlier message.

The review should look at prompt caching instead. Changing `output_config.effort` can invalidate the messages cache, and on some models the tool and system caches too. One apparent change is harmless: sending the default effort value explicitly is equivalent to omitting it, so switching between those two forms isn't a change in effort.